**Design note: what a file verdict can rest on**

Our AI security server answers Inference hooks requests for a Claude Enterprise organization. With file checks (beta) on, Anthropic sends a file frame for a covered upload and we return allow or deny. These rules shape the handler.

*Stateless verdicts.* We don't treat a frame as a unique file. One document attached in a chat or project can yield two unlinked frames with different `request_id` values and separate verdicts, and a repeat upload yields a new frame. Each verdict uses only the frame's contents, which keeps answers consistent for the same file.

*No identity from names.* `file_name` can be chosen by the caller and cleaned or shortened by Anthropic, and the caller can sway `media_type` and `size_bytes`. Any of them may disagree with the file. On a replacement, the name belongs to the stored file while everything else in `file` describes the new one, and the frame doesn't reveal that a replacement occurred.

*Hostile bytes.* The file in `data` is passed on unchecked, so the parser must expect malformed or deliberately harmful input.

*Careful reason matching.* For `unreadable` Microsoft Purview labels, `encrypted` misses some encrypted or rights-protected files. `legacy_binary` appears only when an older binary Office file has no readable label, since a readable one gives `found`. `too_large` concerns label data or its structure, not our file size limit.

*Incomplete visibility.* Files over the size limit can be refused with no frame, and uncovered files can proceed with none. If required content can't be read, **Failure handling** decides and we receive nothing.

*Logging.* General-purpose logs omit `actor`, `file_name`, and `content`, which can hold personal data.